The body parameters of Update Agent, the beta Claude Managed Agents endpoint `POST /anthropic/v1/agents/{agent_id}` on Amazon Bedrock, are `description`, `mcp_servers`, `metadata`, `model`, `multiagent`, `name`, `skills`, `system`, `tools` and `version`. All ten are optional. For the nine configuration fields, omission preserves the value that the agent already has. The tenth, `version`, works differently: it is a check against concurrent overwrites, and leaving it out applies the update unconditionally.